To switch logins on the Claude API, a developer of a garden design assistant has always written `profile = "research"` in Terraform. Now she is setting up Claude Managed Agents on Amazon Bedrock and wants to choose one of her named AWS logins the same way.

In the Anthropic Terraform provider, `profile` is unavailable when `platform = "bedrock"`. Four other arguments are unavailable there too: `organization_id`, `api_key`, `auth_token` and `base_url`.

On this platform the provider signs requests with AWS credentials, and the argument that selects a named set is `aws_profile`:

```hcl
provider "anthropic" {
  platform       = "bedrock"
  aws_region     = "us-east-1"
  aws_account_id = "123456789012"
  aws_profile    = "garden-dev"
}
```

Without `aws_profile`, the credentials come from the default AWS credential provider chain. Either way, the provider stops unless they belong to the account in `aws_account_id`.